Halfway through an overnight grading job, Priya's script logs a parsing error, although the grader's text looks fine when she reads it. She builds a tutoring tool and has a model score its answers in XML.

The same thing happened in the recorded end-to-end run of the Claude Cookbook guide "Retrieval augmented generation" (July 2, 2024), where Claude 3.5 Sonnet judged answers:

```
ERROR:root:XML parsing error: mismatched tag: line 13, column 2
```

The judge's format put reasoning in `<explanation>` and the verdict in `<is_correct>`. On this question, the explanation discussed prompting and contained the literal tags `<thinking>` and `<answer>`, never closed. The error appeared even though the judge had written `<is_correct>true</is_correct>`. A parsing failure therefore doesn't mean the judge rejected the answer. Priya should read the raw verdict and look for stray tags in the explanation.